At the end of each season, an operations engineer at a sports analytics company tidies up with a Go job. Containers of agent notes made during testing should be removed, and those from real projects should be shelved instead.

The Anthropic Go SDK offers both actions on memory stores as beta methods. `client.Beta.MemoryStores.Delete` sends DELETE `/v1/memory_stores/{memory_store_id}` and returns `*anthropic.BetaManagedAgentsDeletedMemoryStore`. `client.Beta.MemoryStores.Archive` sends POST `/v1/memory_stores/{memory_store_id}/archive` and returns `*anthropic.BetaManagedAgentsMemoryStore`.

```go
// deleteParams is an anthropic.BetaMemoryStoreDeleteParams
deleted, err := client.Beta.MemoryStores.Delete(ctx, testStoreID, deleteParams)

// archiveParams is an anthropic.BetaMemoryStoreArchiveParams
archived, err := client.Beta.MemoryStores.Archive(ctx, projectStoreID, archiveParams)
```

In both calls the string argument is a memory store's ID. The job sorts the IDs into its two groups and picks the matching method for each.